**The `updated_at[...]` filters on List Academy Enrollments**

`updated_at[gt]`, `updated_at[gte]`, `updated_at[lt]` and `updated_at[lte]` filter Claude Academy enrollments by update time on the beta Claude API endpoint List Academy Enrollments. Each takes an RFC 3339 timestamp, and they can be combined. The request must also set `order_by=updated_at`. The `[gte]` and `[gt]` filters also return enrollments updated slightly before the timestamp given. Access is restricted to Claude Enterprise organizations without HIPAA readiness enabled, with none for Claude Platform (Claude Console) organizations.

```bash
curl -g "https://api.anthropic.com/v1/organizations/academy/enrollments?order_by=updated_at&updated_at[gte]=2026-12-01T00:00:00Z" \
    -H 'anthropic-version: 2026-10-21' \
    -H "Authorization: Bearer $ANTHROPIC_API_KEY"
```